Some of a QA engineer's checks target an app running on his own laptop, and others target public websites. He wants one tool in Claude Code that can drive a browser in either kind of setup, and he wants to know which service sits behind it before he installs anything.

The Stagehand plugin for Claude Code covers both arrangements. It is powered by Browserbase, and it supports two ways of running the browser: local Chrome, and remote browser sessions. He therefore does not have to choose one setup and give up the other. A request such as "Open my app at localhost:3000 and test the login flow" is among the plugin's example prompts, while remote mode via Browserbase is available for sites with bot detection, rate limiting, or geo-restrictions.